**`provider.project_number` and `subject` for a Google Cloud caller**

`provider.project_number` holds the number of the project associated with a flagged message's sender on Claude Models on Google Cloud (Anthropic managed). Its companion field, `subject`, holds the identifier of the caller. You find both in `actor`, the sender recorded for the message, when you read a Safety Case's flagged message through the Safety Cases API, a beta part of the Compliance API. On this platform, `actor` is a `federated_actor` that names the Google Cloud caller.